**Q: Does a stdio server launched by the MCP Inspector inherit my environment, including `MCP_INSPECTOR_SECRET_KEY`?**

Not directly. The Inspector (v2) does not pass its own environment through. A stdio server receives a short allowlist (`HOME`, `LOGNAME`, `PATH`, `SHELL`, `TERM`, `USER` on macOS and Linux) plus the `env:` values configured for it, so `MCP_INSPECTOR_SECRET_KEY`, the key that encrypts the secrets file, is not handed over.

Treat the allowlist as hygiene, because it does not isolate anything. The server is a process running with your user's privileges. It can open `secrets.json` itself, read `oauth.json` and your catalog, and usually read the Inspector's environment through `/proc/<pid>/environ`.